**I'm new to the Claude Compliance API. When it says "session" and "transcript", what exactly am I getting back? Is a session everything a user did that day?**

No, a session is narrower than a day of activity. In the Compliance API's session endpoints, which are available to Claude Enterprise organizations, one session is one conversation with Claude in an app or agent such as Cowork or Claude Code.

The transcript is the content of that single conversation, in sequence. It consists of the prompts the user wrote, the responses the assistant gave, and the tool calls made during the conversation along with their results. A reviewer reading a transcript therefore sees the tool activity as well as the messages exchanged between the user and Claude.